**Will a turn abort if Anthropic can't authenticate to my MCP server at connect time? I want to know what to alert on.**

The turn keeps going. When a workload authorization grant (beta, by request, in Claude Managed Agents) fails while the session is connecting to the MCP server, the session emits a `session.error` event and carries on without that server's tools. An agent reply therefore doesn't show that the connection succeeded.

Alert on `session.error` and branch on the error type:

| Error type | Cause |
| --- | --- |
| `mcp_authentication_failed_error` | The grant or the token was refused |
| `mcp_connection_failed_error` | The token endpoint is unavailable |

These types describe failures at connection. A token failure during a tool call is reported differently, through an `agent.mcp_tool_result` event with `is_error` set.